**How an MCP skill reaches model context**

Content verification and any required user approval come first when a host application loads a skill from a Model Context Protocol (MCP) server. Only after those steps does the skill enter the model's context. Under the MCP Skills extension (`io.modelcontextprotocol/skills`), they belong to the host's skill-loading path, and the host sends the read through that path when it intends to load the skill. Fetching the `SKILL.md` file is therefore not the same as activation: a `resources/read` call alone leaves the skill unactivated.